Comparing a Safety Case from the beta Safety Cases API (Anthropic's Compliance API) with its Safety Case file in your cloud bucket can show mismatched timestamps. Precision is one cause: files record whole seconds, and the API adds fractions. The file's `created_at` may also be a little earlier. Another cause is what counts as a change. A Safety Notice, meaning a message from Anthropic, that names the case moves the API's modification time, but the file's value moves only when Anthropic writes that file. The field in question is `updated_at`.